An item can go into the cart only when its ID came back from an order tool or a catalog tool in the current session. A matching restriction covers what the customer is told: store terms, availability, prices, and products are quoted solely from tool results present in the conversation. These are the grounding rules of the customer-facing shopping agent in the open-source Claude for commerce blueprint.